A tutoring agency wants lessons to appear on tutors' Zoom calendars, change when a student reschedules, and vanish when a lesson is cancelled. Tomás, who is building the sync, needs to know which permissions cover those basic operations. The granular scopes reference in the Zoom plugin, part of Anthropic's knowledge-work-plugins repository, gives one OAuth scope (a named permission) per Zoom Calendar event operation, each also listed with an `:admin` variant:

```
calendar:read:event         get an event
calendar:read:list_events   list events
calendar:write:event        insert a new event
calendar:update:event       update an event
calendar:delete:event       delete an event
```

According to that reference, creating and editing are separate permissions, and so are fetching one event and listing many. Tomás's sync therefore needs `calendar:write:event` to book, `calendar:update:event` to reschedule and `calendar:delete:event` to cancel. The admin forms append the suffix, as in `calendar:update:event:admin`.